**Q: I know `/matter-intake` in the litigation-legal plugin starts with identification and a conflicts check. What comes after that?**

Eight more steps follow, numbered 3 to 10, in this order: source, risk triage, materiality, outside counsel, internal owners, legal hold, key dates and initial posture. The `/matter-intake` skill belongs to the litigation-legal plugin in Anthropic's anthropics/claude-for-legal repository, and it puts every new matter through the same ten-step sequence so that the portfolio stays comparable. Identification is step 1 and the conflicts check is step 2. Source (how the matter arrived) opens the later run of questions, and initial posture (a one-paragraph theory of the case plus a chosen stance) closes it.